**Defining a helper once for a whole semester**

A teaching assistant for an introductory programming course wants one Claude helper that can be started again for each lab exercise. The question is how little is needed to define it.

In Claude Managed Agents, a minimal Python definition passes three things to `client.beta.agents.create`: a `name`, a `model`, and a `tools` list holding the built-in toolset.

```python
agent = client.beta.agents.create(
    name="Coding Assistant",
    model="claude-opus-5-6",
    tools=[
        {
            "type": "agent_toolset_20260401",
            "default_config": {"enabled": True, "permission_policy": {"type": "auto"}},
            "configs": [
                {"name": "web_fetch", "enabled": False},
                {"name": "web_search", "enabled": False},
            ],
        },
    ],
)
print(agent.id, agent.version)
```

The returned agent is reusable and versioned. Storing `agent.id` lets each lab start its own session without creating the agent again, and `agent.version` can be included in the session's agent reference. Under the `auto` policy shown, calls can pause for approval.